The operations director of a design agency is happy for staff to ask Claude for help in Slack, but he worries that one busy stretch could drain all the money the agency has set aside. His current plan is to check the numbers every Friday and tell people to slow down.

Claude Tag, which brings Claude into Slack on Team and Enterprise plans, has a control for this called the spend limit. Channel, thread and group DM work draws from the organization's usage balance, the amount an Owner funds. The spend limit caps how much of that balance Claude Tag can use in each billing period, and an Owner sets it.

One exception matters: a one-to-one DM from a member with a connected Claude account runs on that member's own account, so the organization's spend limit doesn't cover it.